**Briefing: results Cyera reported from its Claude workflows**

The figures here are estimates given in an interview by two Cyera leaders, Joe Tustin (Principal Technologist for Applied AI) and Steve Klementowski (VP of AI), about workflows at the company after it adopted Claude Cowork.

**Event attendance.** For an event in New York, Tustin said, marketing leadership queried all of Salesforce for the tri-state area and created a list of 3,500 people who fit the demographic Cyera was going after. Each salesperson then received their own list. Confirmations went from maybe 105 to over 400 in one day.

**Weekly ticket call.** Tustin reported that everyone on the weekly ticket review now has an Asana agent. The person who manages the call has an agent that contacts all the others and makes sure everything is up to date, which he said saved her around 12 hours a week.

**Message triage.** Klementowski runs a triage of his Slack direct messages manually. It identifies which messages need his reply, does research in his calendar, Google Drive, Notion, past call recordings and Snowflake, and drafts a response that he then sends himself. His estimate is that a run probably saves him 30 minutes.

**Analytics.** No time figure accompanied this result. Klementowski said everyone in the company now does self-service analytics with Claude, and that this has helped scale the analytics team. That team spends less of its attention on doing the analysis and more on supplying people with data and the context around it.